While preparing a registry for an internal recipe-database integration, a food manufacturer's platform engineer counts three moving parts in the deployment plan: something that performs setup, a proxy, and a client. She searches for three container images to rebuild and finds only two.

Two is the correct number for the MCP tunnel stack in Claude Enterprise. One image is `tunnel-client`. The other is `tunnel-gateway`, which runs both the setup component and `mcp-proxy`, the stack's own proxy. That proxy is separate from any HTTP forward proxy on the company's network.

The mapping matters when a TLS-intercepting forward proxy inspects the stack's traffic. If the setup component's requests are inspected, the image that needs the forward proxy's certificate authority (CA) certificate is `tunnel-gateway`. If the tunnel client's connections are inspected, the image to rebuild is `tunnel-client`.